Everything worked while a bookkeeping agent only looked at the screen and clicked. Then its developer added the ability to enter invoice numbers, and now the program fails with a configuration error before any request goes out.

This is the expected behavior of the computer toolset, in beta in the Claude Python and TypeScript SDKs. A driver, the developer's class that operates the desktop, needs a `confirm` callable once it implements `type`, `key`, or `hold_key`. The callable approves or refuses each call. If it is missing, the constructor raises a configuration error, unless `configs` turns those tools off.

This agent needs to type, so the fix is to pass `confirm`. In TypeScript, `MyDesktop` is the driver, `display` is the desktop wrapper, and `askUser` is the developer's own prompt function:

```typescript
const desktop = new MyDesktop(display, {
  confirm: (ctx) => askUser(`Allow the "${ctx.member}" tool?`)
});
```